**Q: The Claude Cookbook orchestrator example is about marketing copy. I assume it's useless for my documentation work unless I rebuild it?**

A rebuild isn't needed. The Claude Cookbook's Python recipe "Orchestrator workers" (December 19, 2024) lists flexibility as a benefit of the orchestrator-workers pattern: you apply it to a different domain by changing the prompts. Marketing copy is just the example that the recipe uses.

It also lists adaptability. The orchestrator, meaning the central LLM that plans the job and delegates pieces to worker LLMs, works out the best approach for each unique input. For documentation, you would rewrite the prompts for that domain, and the orchestrator would still choose subtasks request by request, so you don't have to hardcode a fixed set.